Claude Code's privacy mod refuses some calls that would not send the user's email address as a client's identity, and it accepts these false refusals for simplicity. Its test only matches the address and a word that declares who is calling, with no parser. Refused examples include a call that sets a User-Agent and sends the address elsewhere, `git log --author=<address> --grep=sec.gov`, a script with the address in an `@author` tag that also holds an identity word, a file written with a sign-off line and the word User-Agent, and real curl's `-user` (`-u ser`).